An operations lead at a manufacturing firm has started letting an AI agent handle parts of a reporting workflow. He needs to decide which steps can run with light oversight and which still need someone watching closely.

Walleye Capital, a hedge fund profiled in Anthropic's article "How to evaluate new models," uses its evals for this kind of decision. Those evals are tests built on the same kind of tasks its researchers work on, run in the same environment. They help Walleye's team understand where in the workflow it can rely on a model and where a person still needs to be more closely involved. They also help Walleye determine how the instructions, tools, and harness around the model should improve. Tests built on his own workflow could answer both questions for him: where people stay involved, and what to fix around the model.